A team that reaches Claude through Microsoft Foundry (hosted on Anthropic), Claude Models on Google Cloud (Anthropic managed), Claude Platform on AWS, or the Claude API itself can upload a file once and reuse it by ID through a stable feature. All four of those platforms offer that capability, the Files API, with a status of stable.